Six inputs are worth asking about at the start of a Zoom Video SDK question: the signature, `password`, `userName`, `topic`, `sdkKey`, and `sdkSecret`, which is for the server only. Finding out which of them the developer holds is one of the fast routing questions in the partner-built Zoom plugin for Claude, listed in its video-sdk skill reference titled "Forum-Derived Top Questions (Video SDK)".